Hiro operates an inventory server over the Model Context Protocol (MCP) and wants to attach the name of the warehouse region to each reply as side information, kept apart from the actual data.

In MCP 2026-07-28 this belongs in the result's `_meta` field, whose type is `ResultMetaObject`. It extends `MetaObject`, the general metadata type, with one result-specific optional key, `"io.modelcontextprotocol/serverInfo"`, and it accepts additional keys.

All `MetaObject` key naming rules apply. A prefix is optional and SHOULD use reverse DNS notation, such as `com.example/`. Prefixes whose second label is `modelcontextprotocol` or `mcp` are reserved for MCP. A non-empty name MUST start and end with an alphanumeric character.

```json
{
  "resultType": "complete",
  "_meta": {
    "io.modelcontextprotocol/serverInfo": { "name": "inventory", "version": "1.0.0" },
    "com.example/region": "north"
  }
}
```